Continuing a conversation from a summary that Claude wrote on Amazon Bedrock's `bedrock-runtime` comes with a standing rule: any request containing the summary's `compaction` content block must carry the `compact-2026-09-04` beta. That block is the one content block of its type returned by the original summary request. These calls use the InvokeModel API, since Converse is not the route for them, and they need a supported model. The feature, currently in beta, is compaction on demand.